`/ship` is a Claude Code command that opens a pull request or merge request for your change. It works with repositories on GitHub, GitLab, Bitbucket, and Azure DevOps. Claude reviews the change, and it then keeps working on the pull request from the session in which you ran the command. Claude Code calls this continuing work a watch, so `/ship` covers the review, the opening of the request, and the follow-up.